**Hi! I'd like my MCP client to show little pictures beside each prompt. Can I get away with supporting SVG only?**

SVG alone won't do. In Model Context Protocol (MCP) version 2026-07-28, a `Prompt` may include `icons`, an optional set of sized icons for a client to display in its user interface. A client that supports rendering icons MUST handle at least `image/png` and `image/jpeg` (including `image/jpg`), both regarded as safe and universally compatible. Two further types sit at the SHOULD level: `image/svg+xml`, which scales but requires security precautions, and `image/webp`, a modern and efficient format. Start with PNG and JPEG, then add SVG and WebP.